**When I build the async Python client for my self-hosted Claude Managed Agents worker, which credential goes in, and under what argument?**

Pass the environment key (the `sk-ant-oat01-...` value generated on the environment's Console page) as `auth_token`. The same key also goes to `EnvironmentWorker`, along with the environment ID:

```python
import asyncio
import os
from anthropic import AsyncAnthropic
from anthropic.lib.environments import EnvironmentWorker


async def main() -> None:
    environment_key = os.environ["ANTHROPIC_ENVIRONMENT_KEY"]
    environment_id = os.environ["ANTHROPIC_ENVIRONMENT_ID"]
    async with AsyncAnthropic(auth_token=environment_key) as client:
        worker = EnvironmentWorker(
            client,
            environment_id=environment_id,
            environment_key=environment_key,
            workdir="/workspace",
        )
        task = asyncio.create_task(worker.run())
        await task


asyncio.run(main())
```

`.run()` loops until cancelled. Keep the `task` handle for shutdown: cancel the task instead of killing the process, so the worker can stop its in-flight work item and upload changed memory files before it exits.